Dalia manages a small online bookshop and relies on a monitoring service to tell her whether the store is up. She has started using Claude for daily work and wonders whether it can be linked to that service, and where such a link would come from.

Her monitoring service is Better Stack, and there is a Better Stack plugin for Claude listed in the Claude plugin marketplace. The listing describes it as "observability for AI agents" and names five areas in parentheses: logs, metrics, dashboards, uptime and incidents. Whether her shop is reachable falls under uptime.

To set it up, Dalia opens the plugin's marketplace page and uses its "Add to Claude" link, which opens in a new tab. The address shown on the listing is `mcp.betterstack.com`.